The `--yes` flag of `ant apply`, the Claude CLI command that creates and updates Claude API resources from files, applies the plan without asking for confirmation. It is required to apply when no terminal is attached, which is the normal situation in CI. Leave it out there and the command prints its plan, then stops with this message:

```text
cannot ask for confirmation without a terminal; re-run with --yes to apply, or --dry-run to see the plan only
```